A product designer is prototyping a desk display that shows Claude's permission prompts, and her developer is writing the device code from scratch. They disagree about what to follow: he wants to mirror Anthropic's example firmware, and she asks whether some document defines what a device has to do.

The CONTRIBUTING.md of anthropics/claude-desktop-buddy settles it: "The protocol is the stable surface — `REFERENCE.md` is the contract, this firmware is just one way to honor it." The protocol is the BLE protocol that the example device speaks.

Their display should therefore be built against `REFERENCE.md`, with the firmware serving as one worked example. The repository's README agrees, telling people who build their own device that they don't need any of the code there, and pointing to `REFERENCE.md` for the Nordic UART Service UUIDs, JSON schemas and folder push transport.